A developer building a travel-planning assistant has one agent hand hotel and flight tasks to helper agents, and she wants to know where to state what the traveler actually asked for, so that the server's permission checks treat it as her wish.

On Claude Managed Agents (beta), this setup is a multiagent session: a coordinator agent delegates to subagents, and each agent runs in its own thread, a separate event stream with its own history. Under the `auto` tool permission policy, the client's intent comes only from what the client sends on the primary thread. Two things qualify: the text of `user.message` events, and the description inside a `user.define_outcome` event.

She therefore writes the traveler's request, such as which bookings may be changed, into a `user.message` on the primary thread or into the outcome description.